**Q: Elsewhere in the config, zero disables a cap. I left `CMA_LIMITS__MAX_EVENT_READ_BYTES` at zero on our self-hosted Claude Managed Agents server, yet a huge thread still ended its session. Bug?**

That is the intended behavior. For `limits.max_active_sessions` and `limits.max_streams_per_session`, `0` does mean no limit, but `limits.max_event_read_bytes` reads it differently. There, `0` is the default, and it makes the limit depend on the container's memory limit.

The setting caps how many bytes of one thread's events the server reads into memory. When a turn reads a thread larger than the cap, the session ends permanently. The `event read limit` line in the startup log shows the value that your server arrived at. To make room for longer sessions, raise the container's memory limit, because raising only the setting can make the server run out of memory.